While reading main.log on a colleague's laptop, a systems administrator at a publishing house finds a configuration warning about an organization that is not on the approved list. The colleague is chatting with Claude without trouble, and the administrator wonders what tightening the rule would change.

The behavior comes from `enforceConsoleSignInOrgList`, a Claude Desktop on 3P key (since version 5.11492.0, MDM profile only). It applies where the profile sets `forceLoginOrgUUID` and uses Claude Console sign-in with the Anthropic (Claude API) provider.

With the key off or unset, an unlisted organization's sign-in works and the warning in main.log is the result. With the key on, chats, tasks and Code do not start on that sign-in. The app also renews the saved sign-in with Anthropic at each launch, and if that renewal fails, no session starts.